**Seeing what is blocking a deal's close**

Status, critical path and days to close are the three things that the Corporate Legal plugin keeps on a deal's closing checklist, so that a user can see what is blocking close. New items come in from diligence findings and schedule builds and have their status tracked, which is why the plugin's Claude marketplace listing describes the checklist as self-updating. The component that does this work is called closing-checklist.